A developer building an iPhone gardening journal lets users pick among several Claude models. She has started a spreadsheet tracking which request options each model tolerates, planning to write an `if` statement for every case.

Claude for Foundation Models, the beta Swift package that plugs Claude into Apple's Foundation Models framework on the OS 27 betas, already does this bookkeeping. Every `ClaudeModel` value declares what its model accepts: sampling parameters, effort levels, adaptive thinking, structured output and image input. The package reads those capabilities to decide which fields go into a request. This matters because sending a field that a model rejects is a hard error.

The compiled-in constants come with the right capabilities, so naming one is enough:

```swift
ClaudeLanguageModel(name: .opus5_5, auth: auth)
```

Here `auth` is the app's credential, and `.opus5_5` selects Claude Opus 5.5.